The Early Reachability Audit, stage 2 of the attack-surface-analysis pipeline in the Claude Security plugin for Claude Code, handles entry points passed along from stage 1 as "leads, not inventory". Stage 1 inventoried what the default configuration exposes, whereas stage 2 works under a configuration-independent rule. Claude therefore re-verifies each inherited entry point against the code and extends the list to entry points that exist only under some configuration.